Claude Desktop's `GET /api/oauth/usage` request, which fetches a user's limits from an LLM gateway, is also sent after Claude's replies. Its rate depends on how much of a limit the user has used. At 75% or more of a limit, the app sends it at most once a minute. Otherwise, it sends it at most once every five minutes.